While debugging a remote interview tool, a QA tester asks the app for the best picture resolution available and gets back the bare number 3. She needs to know what that number stands for.

In the Zoom Video SDK for Web, `stream.getVideoMaxQuality()` returns the maximum video quality as a number. The Zoom plugin's video-sdk/web skill, in Anthropic's knowledge-work-plugins repository, lists the mapping: 0 means 90P, 1 means 180P, 2 means 360P, 3 means 720P, and 4 means 1080P. Her result of 3 therefore indicates a maximum of 720P. The method is called on the media stream, which `client.getMediaStream()` returns once the session has been joined.

```javascript
const stream = client.getMediaStream();
const maxQuality = stream.getVideoMaxQuality();
// 0=90P, 1=180P, 2=360P, 3=720P, 4=1080P
```